**I've written MCP servers in TypeScript before. How do I route Claude Code's permission_request notification to my handler in a channel?**

Pass a Zod schema to `mcp.setNotificationHandler`. Routing is done on the `z.literal` in the `method` field, so one schema serves as both the validator and the dispatch key:

```ts
import { z } from 'zod'

const PermissionRequestSchema = z.object({
  method: z.literal('notifications/claude/channel/permission_request'),
  params: z.object({
    request_id: z.string(),
    tool_name: z.string(),
    description: z.string(),
    input_preview: z.string(),
  }),
})

mcp.setNotificationHandler(PermissionRequestSchema, async ({ params }) => {
  // format the prompt and send it to your platform
})
```

Here `mcp` is your channel's `Server` from `@modelcontextprotocol/sdk`. Register this between the constructor and `mcp.connect()`. The server must also declare `claude/channel/permission`, which is appropriate only when it authenticates senders. Claude Code channels are in research preview.